**Q: I set a `timeout` on my background hook in Claude Code, figuring it would be cut off if the tests hang. It ran well past the limit. What am I missing?**

The limit doesn't apply in that situation. An async hook is a command hook with `"async": true`, and once it is running in the background, Claude Code doesn't enforce `timeout` on it. So don't count on that field to stop a hung test run.

The exception is a hook you run with `asyncRewake`, the variant that wakes an idle session immediately when it exits with code 2. Claude Code still enforces `timeout` on those hooks. Check which of the two your configuration uses before relying on a time limit.